**The bug in taking only the first tool call**

A handler that picks out the first tool call in Claude's response and ignores the rest looks correct as long as each response holds a single call. It breaks once the application has given Claude several tools and a Messages API response arrives with two or more `tool_use` blocks, the blocks that hold Claude's calls. The later calls are never run or answered. Such responses are legitimate, so the handler has to expect them: calling multiple tools in one response is known as parallel tool use.